Creation time decides which sessions stand to lose files when you restore a database backup of self-hosted Claude Managed Agents: any session created after the backup is exposed. A redeploy of 0.16.x or earlier uses a different test, because there even an older session is exposed if it ran at some point after the upgrade. For each affected session whose output you want to keep, make one `.tar` archive of its `/workspace` directory.